**Can I delete the `system_actor` line from the sample Security posture queries?**

*It looks like boilerplate, and I like short rules.*

Leave it in. An automatic change in Security posture, such as an attestation that ended (`lapsed`), keeps the attestation's `status`. The Compliance API Activity Feed activity for that change can therefore still read `accepted_risk`, even though it is not an acceptance. Without the line, your security information and event management (SIEM) rule would report it as if someone had accepted a risk.

Anthropic's sample accepted-risk rule and Failed-control rule both include this condition for that reason:

```sql
AND actor.type != "system_actor"
```

With it, the rules matching `accepted_risk` and `control_failed` skip automatic changes.